**Q: A colleague says putting one GPLv3 program on a disc with my unrelated programs forces all of them under the GPL. Is she right?**

No, provided the compilation qualifies as an "aggregate." GPLv3 states that including a covered work (the licensed program or a work based on it) in an aggregate does not cause the license to apply to the aggregate's other parts.

To qualify, the other works on the storage or distribution medium must be separate and independent, not by nature extensions of the covered work, and not combined with it into a larger program. The compilation and its copyright must also not be used to limit users' access or legal rights beyond what the individual works permit. GPLv3 is reproduced for FFmpeg 7.0.2 in THIRD_PARTY_NOTICES.md in anthropics/skills.